Every request from a news-summarizing service's largest client has succeeded for weeks, and the developer takes this as proof that the client's no-retention arrangement still stands.

Successful calls prove nothing here. On Claude Platform, Anthropic can decline or withdraw zero data retention (ZDR) for an end customer that a platform marked as eligible, and the workspace used for ZDR traffic might keep serving that customer without returning an error. The developer needs a scheduled check instead: for each marked ZDR customer, read `programs.efs.status` (`Programs.Efs.Status` in C# and Go). The name refers to Enterprise Frontier Safeguards (EFS) because ZDR and EFS share one mark. A status of `rejected`, or `pending` after `active`, means ZDR must stop. The status doesn't show every refusal, so the service also stops ZDR whenever Anthropic tells it to.